A materials planner has found part numbers that disagree between two of her plant's exports. She would like help correcting them, but she worries that an assistant might rewrite records before she has looked at the changes.

Claude for Manufacturing, a plugin in Anthropic's claude-plugins-official repository, addresses this with a rule its README states as "Nothing is applied without a yes." Corrections to a plant's data are proposed, shown, and applied only on approval. The README treats coding a fix and applying it as two separate decisions, so the existence of a worked-out correction does not mean her data has changed. She sees the proposal first, and it takes effect only if she approves it.

The plugin is a reference implementation. It is not actively maintained or monitored and is provided AS IS, without warranty.